**`BetaWebFetchURLSources`**

`BetaWebFetchURLSources` is an object in the Claude API beta Messages reference that sets which sources contribute to the set of URLs the web fetch tool may fetch. Each of its keys is a tagged variant. The `user_input` key is either `all` or `none`. The object also has two tool filters, and each one is `all`, `none`, `only` or `except`. With `only`, just the named tools' results count, and with `except`, every result counts apart from those of the named tools. A tool named in a filter must be declared in that request's `tools[]`.